Claude Tag session transcripts, the records of one kind of cloud session in the Compliance API, are deleted by any of three actions:

1. Removing a channel.
2. Deleting the channel in Slack.
3. Disconnecting a Slack workspace.

After any of them, the Compliance API cannot return the affected transcripts. An organization that must retain these transcripts should export them to its own archive as it ingests them.